**Q: We just sent our connector in for the Claude directory. Is there somewhere I can keep an eye on it, or do I wait for an email?**

There is a dashboard for this. Any organization that submits a connector to the Claude directory gets a submissions dashboard in the developer portal, at claude.ai/directory/manage. It is meant for connector authors who have already submitted, and it handles three jobs. You can follow a submission as it moves through review. After your remote MCP server is published, you can monitor its health and how much it is used. You can also edit your directory listing from there.